**What should my MCP App show while data loads?**

*My inline card takes a moment to fetch results. I was going to drop a spinner in the middle. Fine?*

Use a skeleton screen instead, which is a placeholder shaped like the content that is on its way. In an MCP App, an interactive interface within a Claude conversation, spinners should be avoided for inline content because skeletons feel more native.

Build the skeleton to match the layout structure of the final content. If the finished card shows a title above three result rows, the skeleton should have a title-shaped block above three row-shaped blocks. Matching the structure makes the swap smooth when the real content arrives and replaces the placeholder.